**Q: I made a memory store through the Claude API and gave it a sloppy name. Do I have to throw it away and start over, or can I edit it?**

You can edit it in place. The Claude API has a beta endpoint called Update a Memory Store, which you call as `POST /v1/memory_stores/{memory_store_id}`. It lets you change three things on a store that already exists: `name`, `description` and `metadata`. Every one of those body parameters is optional, so a request that only fixes the name can send just that field:

```json
{"name": "support-notes"}
```

One limit applies: if the memory store has been archived, the update is rejected with HTTP status 400.